Pattern 5, REST API + Reports, in the Zoom plugin's guide "Retrieve Meeting Details and Subscribe to Events" supplies historical data rather than real events. It is the pattern that needs only the `zoom-rest-api` skill. The guide suggests it for historical analysis, batch processing, audit logs, compliance reports, backup and recovery systems, and any case that has no real-time requirements.